Anthropic's case study on Praxis AI, a company that builds virtual teaching assistants called professor digital twins with Claude in Amazon Bedrock, lists two growth and outcome results. Usage of the Praxis platform across higher education increased 15x, which CEO David James Clarke IV described as "15x usage in 6 months." Class averages also improved by a full letter grade after professor digital twins were implemented.